**`CallToolResult` in the Python MCP SDK**

`CallToolResult` is the object a tool returns in the Python SDK for the Model Context Protocol (MCP), version 2.4.0 or higher, when it wants to send hand-formatted text together with structured data. Its `content` argument takes a list such as one `TextContent` item of type `"text"`. Its `structured_content` argument takes the JSON form of a Pydantic model instance, produced by `model_dump(mode="json")`. Below, `forecast` is an instance of a `Forecast` model that describes the output, and `text` is the readable string.

```python
return CallToolResult(
    content=[TextContent(type="text", text=text)],
    structured_content=forecast.model_dump(mode="json"),
)
```